`defaultView` and `sharingMode` are string options of `ZoomMtg.init()` in Zoom Meeting SDK Web Client View, the full-page Zoom meeting interface. `defaultView` accepts `'gallery'`, `'speaker'` or `'multiSpeaker'`, and its default is `'speaker'`. `sharingMode` accepts `'both'` or `'fit'`, and its default is `'both'`. This call overrides each default:

```javascript
ZoomMtg.init({
  leaveUrl: '/meeting-ended',
  defaultView: 'gallery',
  sharingMode: 'fit'
});
```